**How do I give my Go Managed Agents agent its tools, like web fetch and search, and where do their settings go?**

Add the agent toolset, a bundle of tools that includes `web_fetch` and `web_search`, as one entry in `Tools` on `anthropic.BetaAgentNewParams`. In Anthropic's Go SDK each entry is a union, and the toolset's variant is `OfAgentToolset20260401`:

```go
Tools: []anthropic.BetaAgentNewParamsToolUnion{{
    OfAgentToolset20260401: &anthropic.BetaManagedAgentsAgentToolset20260401Params{
        DefaultConfig: defaults,
        Configs:       perTool,
    },
}},
```

There are two places for settings. `DefaultConfig` carries defaults for the toolset, such as the permission policy, and has type `anthropic.BetaManagedAgentsAgentToolsetDefaultConfigParams`. `Configs` carries settings for individual tools, for example switching `web_fetch` off, and has type `[]anthropic.BetaManagedAgentsAgentToolConfigParamsUnion`. In the snippet, `defaults` and `perTool` are values of those two types. Pass the finished params to `client.Beta.Agents.New`.